Before starting on a game-modding helper, a developer sketches her own function definitions for running commands, editing files and keeping notes between chats. She suspects that someone has designed these already.

Claude Platform offers Anthropic-schema client tools for such jobs. There are five: memory, bash, text editor, computer use and browser use. Anthropic publishes the schema for each one and trains Claude on it, so she has no schema to design. Her three needs map to bash, text editor and memory.

The word "client" marks the part that stays with her. These tools run in her application: Claude responds with `stop_reason: "tool_use"` and a `tool_use` block, her code carries out the operation, and her code returns the `tool_result`. That separates them from server tools such as web search, which run on Anthropic's infrastructure with no handler code.